The head of a product inspection team worries that suppliers will resent an automated helper and that her specialists will be left with nothing useful to do. Lotte Homeshopping's experience with Moni, its Claude-powered assistant for product partners, speaks to both concerns. Anthropic's case study reports that a survey of the Korean home shopping operator's fashion partners revealed reduced product launch timelines and increased partner satisfaction. It also says the automation freed the quality assurance (QA) team to focus on complex cases, while partners received accurate, consistent information without delays. The survey covered fashion partners, the group Moni first served.